Five questions narrow down why Zoom Video SDK callbacks stay silent on Windows. Does the code call `PeekMessage` or `GetMessage` on the same thread as `joinSession()`? Is that loop running, so that logging placed in it prints continuously? Has the delegate that receives callbacks been registered? Are all of its methods implemented? Is the SDK initialized, judging by what `initialize()` returns? These questions make up the Diagnostic Checklist in `windows-message-loop.md`, a troubleshooting guide in the Zoom plugin for Claude.